**Q: When one server fails during `claude mcp add-from-claude-desktop`, the whole import aborts, right? That's what happened to me last time.**

That was the behavior before Claude Code v2.1.205, when the first failing server stopped the import. From v2.1.205 on, the command, which brings MCP servers you select from Claude Desktop into Claude Code, keeps going. It imports the other selected servers and prints one line for each server it couldn't add, for example:

```text
Could not import my server: Invalid name my server. Names can only contain letters, numbers, hyphens, and underscores.
```

Each line starts with `Could not import`, followed by the server name, and the text after the name gives the reason. Only the servers named in those lines need your attention.